Everyone in a Slack channel can read whatever Claude posts there, even when the answer was produced from one member's own connector, such as that member's CRM accounts. Use of the connector stays with its owner alone, but the posted result is open to the whole channel. Anthropic noted this visibility on September 24, 2026 when announcing personal connectors for Claude Tag (beta).